**"I don't know" and quote-before-answering**

Two prompt techniques in Claude Academy's Introduction to Evals course each take only a line or two added to an existing prompt. Letting the model say "I don't know" means stating what to return when the document doesn't hold the answer, such as `null`. Quote-before-answering means having the model pull out the sentence that supports its answer first and then answer from that sentence. Both aim at unsupported answers, which are answers the document doesn't back up.